**Q: Isn't repeating an RFP's own wording back at the evaluators a cheap trick?**

The grant-rfp-writer skill in Anthropic's Small Business plugin says it is not. It tells Claude to mirror the evaluators' language, meaning to reuse the exact phrase from an evaluation criterion in the response. If a criterion reads "demonstrated experience with occupied-facility work," the proposal should use that phrase. The skill's drafting reference explains that evaluators score against a sheet, often quickly, so they need to locate where a response meets each criterion. It describes making that match findable as "basic courtesy to the reader" rather than a trick.